Before a Model Context Protocol server can count on delivering interactive interfaces, the client and the server have to agree on it explicitly, using the extension capabilities mechanism. Support is optional, and the addition is backwards-compatible with existing MCP. This negotiation requirement applies to MCP Apps, the extension whose accepted design is recorded in SEP-1865, created on 2025-11-21.